**Handover note for a member who has just received Can manage**

Your custom role now has **Can manage** in its **Security posture** row, which gives you working access to the Security posture page in claude.ai. These are the limits and hazards of that access.

**What you can do.** You can see the page, attest on it, and clear attestations. Colleagues with **Can view** can only look. Turning the page off and on is outside both settings.

**Editing comments.** You can replace or delete comments on the page, and authorship does not limit this: a comment that another member saved is as editable for you as your own. Check who wrote a comment before you overwrite it.

**Clearing.** When an attestation is cleared, its comment is deleted along with it. This holds whoever does the clearing, and there is no undo. If the wording matters, copy it elsewhere first, and keep in mind that a clear has other costs besides the lost comment.

**Refused saves.** The page may reject an attestation on account of its comment. Handing the same save to an Owner will not help, because these refusals are the same for every role.

**If the page gets turned off.** Members with the right to do so use **Turn off Security Center**, found in the actions menu at the end of the page's header row. Tell anyone who runs an integration when that happens: the Compliance API's Security posture endpoint returns 404 for our organization for as long as the page stays off.